One step in the setup instructions for his web agent confused a graduate student for an hour, and later he hit what looks like a bug. He wants both reports to reach the people who maintain the tool and does not know where they should go.

The TinyFish plugin for Claude includes a component called `feedback` for this purpose. It files structured feedback about TinyFish, and it accepts bug reports, confusing setup steps, missing features, or a diagnostic report from `doctor`, the plugin's component that diagnoses and repairs a setup. The feedback is filed by creating a GitHub issue on the repository tinyfish-io/tinyfish-cookbook. The student's unclear setup step and his bug both fall within the kinds of report that `feedback` handles, and that repository is where the resulting issue appears.